**Capping spend on one agent run at $25**

We let a Claude Managed Agents session work on long tasks and finance wants a ceiling. How do I express that in C#, and when?

**Answer.** Set `Budget` in the beta call that creates the session. That is the only opportunity: a session that was created without a budget can't be given one later.

```csharp
using Anthropic.Models.Beta.Sessions;

var session = await client.Beta.Sessions.Create(new()
{
    Agent = agent.ID,
    EnvironmentID = environment.ID,
    AsyncTools = new BetaManagedAgentsSessionAsyncToolsEnabledParams(),
    Budget = new() { MaxListCost = new() { Amount = "2500", Currency = "USD" } },
});
```

`agent` and `environment` are your existing agent and environment. Watch the unit of `Amount`: it is a string counted in cents. `"2500"` means $25.00, and `"500"` would mean $5.